The animated checkmark that a tax preparer scripted for his office's Slack looks rough. Its strokes are hair-thin and jagged, and a colleague asked whether it was a stand-in for the real artwork.

Anthropic's slack-gif-creator skill, part of the anthropics/skills repository, addresses this fault. It tells Claude to always set `width=2` or higher for outlines and lines, because thin lines drawn with `width=1` look choppy and amateurish. `width` is the argument that sets line thickness in the PIL ImageDraw calls that the skill uses for drawing shapes. The skill's own examples go above the minimum, with 3 for an outline and 5 for a line:

```python
draw.ellipse([x1, y1, x2, y2], fill=(r, g, b), outline=(r, g, b), width=3)
draw.line([(x1, y1), (x2, y2)], fill=(r, g, b), width=5)
```

The rule serves a broader standard that the skill states: "A good Slack GIF should look polished, not like placeholder graphics."